How a DCF price per share moves when its assumptions change is shown in a pair of two-way grids: one crosses WACC (weighted average cost of capital) with terminal growth, the other crosses revenue CAGR with terminal-year EBITDA margin. Both state their base case; in the illustrative tables these are WACC of 10.8% with growth of 2.5% giving $46, and revenue CAGR of 25% with a 32% margin giving $56. Claude is told to produce both grids in Task 3 of Anthropic's initiating-coverage skill (financial-services repository), which labels this step CRITICAL.